Debug endpoints and in-application file editors reachable by default, version strings and metadata an application volunteers, alternate logins or credential mechanisms that default functionality never uses, and multiple routes to one identity or piece of metadata can all be reachable yet unneeded. Claude is told to check for each of them. In the Claude Security plugin's Default Attack Surface Reduction stage they fall, in that order, under administrative and diagnostic conveniences, fingerprinting emitters, redundant authentication channels and enumeration paths.